**Decision record: a rules helper for a board game community**

*Context.* Players ask the same questions about a large set of rulebooks and errata. They want to ask in Discord, the maintainers want to test in a browser first, and moderators want a weekly digest of rules topics. The project builds on Claude Managed Agents, which is in beta.

*Decision 1: chat surface.* The `anthropics/claude-quickstarts` repository has one complete, runnable chat app per framework: `managed-agents/chat-sdk` for Vercel's Chat SDK, `managed-agents/assistant-ui` for assistant-ui, and `managed-agents/copilot-kit-ag-ui` for CopilotKit with AG-UI. We start from `managed-agents/chat-sdk`. It is a research analyst in a browser chat, and every conversation is backed by one persistent session, meaning a running agent instance that holds the transcript. Replacing the Chat SDK adapter carries the same handler to Slack, Teams, Discord or WhatsApp, which covers both our browser testing and the Discord launch.

*Decision 2: repeated questions.* We will study the knowledge wiki quickstart, `managed-agents/knowledge-wiki` in the same repository. It distills a document corpus one time into a knowledge wiki and answers later questions from that wiki at a fraction of the cost. Our rulebooks are the corpus, and repetition is the pattern that this quickstart targets.

*Decision 3: weekly digest.* No player message starts this job; it recurs on the calendar. Scheduled deployments are the Claude Managed Agents feature for such work, since they run an agent on a recurring cron schedule.

*Consequences.* The chat app and the knowledge wiki are separate quickstarts, so combining their approaches is our own engineering work. The research analyst persona also has to be rewritten for board game rules.